A schema field is the object that describes one column of a BigQuery table in the REST API. The bigquery-api skill's reference in anthropics/claude-tag-plugins gives its shape as follows:

```
{"name","type","mode":"NULLABLE"|"REQUIRED"|"REPEATED","description","fields":[...]}
```

The `mode` key takes one of three values: `NULLABLE`, `REQUIRED` or `REPEATED`. An array is any type whose `mode` is `"REPEATED"`. A struct is declared with type `RECORD` and holds its members in the nested `fields` list.